**`mcpServerUrl` on a vault credential (Java SDK, beta)**

`mcpServerUrl` states which MCP server an OAuth credential is meant for in Claude Managed Agents. It is a builder method on `BetaManagedAgentsMcpOAuthCreateParams` in the Anthropic Java SDK and takes a URL such as `https://mcp.slack.com/mcp`. An agent definition declares its MCP servers without authentication. The credential lives in a vault instead, and a session receives it when that vault is attached with `.addVaultId(vault.id())`.

```java
BetaManagedAgentsMcpOAuthCreateParams.builder()
    .mcpServerUrl("https://mcp.slack.com/mcp")
    .accessToken("xoxp-...")
    .expiresAt(OffsetDateTime.parse("2026-04-15T00:00:00Z"))
    .refresh(refreshParams) // a BetaManagedAgentsMcpOAuthRefreshParams
    .build();
```